**The "Plugins and skills" switch and synced plugins**

"Plugins and skills" is a switch for Claude Enterprise organizations. Since November 30, 2026, having it off means that synced plugins are blocked in Cowork and in the Code tab in Claude Desktop. Chat already blocked synced plugins for organizations with the switch off, so the change brought Cowork and the Code tab in line with chat.